Halfway through relabeling a music library, an agent's swarm of helpers turns out to be using an outdated genre list, and the operator wants the work stopped.

The swarm is a workflow run on self-hosted Claude Managed Agents, the background execution of an agent-written script under dynamic workflows (beta). The `cma-server sched` command lists open runs when given `runs`. Replacing `runs` with `end-run <session-id> <run-id>` ends one run, and `end-run <session-id> --all` ends all of a session's runs. On Kubernetes:

```bash
kubectl -n cma-server exec deployment/cma-server -- /usr/local/bin/cma-server sched -config /etc/cma-server/config.yaml end-run <session-id> --all
```

With `earlierNames: true` in the server values file, the earlier object names apply.

An ended run can't be resumed. The session's agent can still start another one; to prevent that, the operator saves any needed files and then archives the session.